Not every organization can use the self-hosted form of Claude Managed Agents, because the offering is access-gated. Whom should a company contact to get it? Its Anthropic account team handles requests for access. Before asking, a developer can check whether one of their Claude Console organizations is already approved. If so, the steps are to sign in to the Claude Console, select that organization, and load the self-hosted Claude Managed Agents documentation page again.